**If I ask the commerce-agents merchant agent for a win-back campaign, it sends the campaign right away, doesn't it?**

No. The marketing-campaigns skill in anthropics/commerce-agents sorts the work by type. A review only reads the campaign figures. A draft, a copy change or a budget move is staged, which means it waits for a person to approve it. Scheduling, sending and spending take place after that approval in the host's campaign system, the system of the deployment that runs the agent. The skill also instructs Claude to tell you this when it hands a change over, so a win-back draft should arrive with a note that the host's system does the sending once it is approved.